Signing out and back in several times a day has become routine for the developer of a hiking-trail advisor, who moves between a sandbox workspace and a live one on Claude Platform.

Anthropic's `ant` CLI handles this with named profiles, which are separately stored logins. Because each interactive login token is tied to at most one workspace, the pattern is one profile per workspace:

```sh
ant auth login --profile sandbox
ant auth login --profile live --workspace-id wrkspc_01...
```

The first command creates the `sandbox` profile if it doesn't exist yet and presents a picker in the browser for choosing the organization and workspace. The second supplies the workspace ID up front, so the picker is skipped and the profile binds to that workspace directly. A login that names a profile also makes it the active profile, so `live` is active after these two commands.